Amara, a data analyst, has two recurring annoyances in Claude Code. She holds down Backspace to wipe long drafts she might want later, and she wishes she could return to how her code and conversation looked several turns ago.

Double `Esc` covers both, and the result depends on whether the prompt holds text. Outside vim mode, pressing `Esc` twice with text in the input clears it and saves the draft to history, so pressing `Up` brings it back. Pressing `Esc` twice on an empty input opens the rewind menu, where she can restore or summarize code and conversation from an earlier point.

To rewind while a draft is present, she clears the draft first and then presses `Esc` twice again. A colleague who uses vim mode opens the rewind menu from NORMAL mode.